`pptx-author`, the skill in Anthropic's financial-services repository that produces a PowerPoint file in headless managed-agent sessions, tells Claude how to build the deck: write a short Python script and run it with Bash. The library the script uses is `python-pptx`, and the skill's example script begins with these imports:

```python
from pptx import Presentation
from pptx.util import Inches, Pt
```